Claude Code v2.1.301 is the version boundary for misleading deleted-branch errors on self-hosted runners. Before v2.1.301, other failures with `couldn't find remote ref` in their error output were also reported as a deleted branch. If the branch exists and the runner is older than that version, upgrade the runner so that a different failure shows its own error, then send the session a new message or start a new one from a pushed branch. Self-hosted environments, which run cloud sessions in your network, are in public beta on Team and Enterprise plans.